Every highlight in a journaling app runs one letter too far, swallowing the capital that starts the next sentence. The developer had added 1 to the end position when slicing the note's text in Python.

The positions come from the Claude API citations feature, where plain text documents are cited with `char_location` objects. `start_char_index` is 0-indexed and `end_char_index` is exclusive, which already matches Python slicing. A short sample shows it:

```python
text = "The grass is green. The sky is blue."
text[0:20]   # "The grass is green. "
text[20:36]  # "The sky is blue."
```

The first sentence is cited from 0 to 20, and its `cited_text` is "The grass is green. " with the trailing space included. The second runs from 20 to 36. Index 20 is the "T" of the second sentence, so the extra 1 pulls it into the first highlight. Dropping it fixes the bug.